Capitec, a South African bank, built its systems to serve perhaps five or ten million clients comfortably, and those systems ended up carrying 26 million. Group CIO Andrew Baker described them as being "at the edge of what the systems would yield." A rebuild on AWS put an end to the run of month-end outages. Support still took most of the engineering team's time, however: Baker said seventy percent went to audits, support and uptime, with about a day a week left for product development.